`max_tokens` on Claude Fable 5 and Claude Fable 5.1 is a hard ceiling on total output, and total means thinking added to response text. The recommendation to make it large depends on effort, the Claude API level of token spending. On Claude Fable 5 it applies at `high` and `xhigh`. On Claude Fable 5.1 it applies at `high` and every level above.